A marketer who manages several Attentive accounts is not limited to one of them when working from an AI assistant. Moving between the accounts that the marketer has access to is a capability of the Attentive MCP server, which connects Attentive accounts to Claude and other AI assistants. The Claude marketplace listing for Attentive describes this switching for anyone who manages more than one account.